New entries can show up in the channel list of the Claude Tag API (beta, Claude Enterprise organizations only) without anyone setting those channels up deliberately. Someone may have added Claude to the channel in Slack where Claude wasn't off, saved a permitted setting on it, or used Claude there for the first time. Each of these actions remains allowed under Claude Tag read-only mode, and each can set the channel up as a side effect.